Rafael, a contractor, has inherited a half-finished tool that shows the hold cases in a client's Zoom chat. The remaining job is a screen that shows the files belonging to one case, with a download link beside each. He wonders whether a single permission covers both steps.

It takes two, according to the granular OAuth scopes reference in the Zoom plugin for Claude, held in Anthropic's knowledge-work-plugins repository. In Zoom Team Chat such a case is a legal hold matter, and the reference gives a separate scope (OAuth permission string) for each file endpoint. "List legal hold files by given matter" uses `team_chat:read:list_legal_hold_matter_files:admin`. "Download legal hold files for given matter" uses `team_chat:read:legal_hold_matter_file:admin`. Both are `read` scopes listed only with `:admin`. The listing scope begins with `list_` and ends in the plural `files`, while the download scope uses the singular `file`.